**What to gather before connecting an AWS service to Claude Tag**

Collect the access key of an IAM user or role, its matching secret, and the endpoint host Claude should call, for instance `lambda.us-east-1.amazonaws.com` or `s3.us-east-1.amazonaws.com`. If the credentials are temporary ones issued by AWS STS, collect the session token as well; otherwise that value stays empty. They go into **Access key ID**, **Secret access key**, **Allowed websites**, and **Session token**, respectively, on Claude Tag's custom connector form once the credential type is **AWS SigV4**.